**My understanding is that I should start with the runbook in the single-agent-loop-kit support-desk example and leave the answer key closed until I've finished auditing. Have I got the order right?**

That's the intended order. In the support-desk example of Anthropic's single-agent-loop-kit, `RUNBOOK.md` explains how to run the kit on the example. `ANSWER-KEY.md` gives the verdict that each subagent was built to deserve, and it is meant to be read after the audit. The example was constructed so that each of its six subagents has a known right answer, which lets you check your own audit against the key once you have finished.